A frontend engineer at an online shop has a recording of a customer's broken visit, but she has no spare hour to drag a playhead back and forth looking for the moment things went wrong. She wonders whether her AI agent could do the looking.

Subtext addresses this problem. It is a session replay product, meaning a tool that records real user sessions for later inspection, and it is built for AI agents instead of humans. It is listed in the Claude marketplace at claude.com/marketplace/plugins/subtext-connector, where an "Add to Claude" button appears.

Once she connects Subtext, her Claude agents can open real production sessions and investigate them directly. The listing says there is no timeline to scrub and no video to watch, because the agent works with the session data itself.